Each morning a sailing club's developer pastes the forecast and the list of free boats into the prompt of the members' assistant. By afternoon both are stale.

Today's weather and the contents of the club's booking database are fresh or external data. Anything outside Claude's training data, or specific to the developer's own system, needs a tool to fetch it, so tool use on the Claude API replaces the pasting.

Boat availability suits a user-defined tool. The developer supplies a schema, Claude returns a `tool_use` block with arguments, and the app queries the database and answers with a `tool_result` block. Public information such as the forecast can come through `web_search` or `web_fetch`, which are server-executed tools: the app enables them in the request and Anthropic runs them. In both cases the data is fetched when a member asks.